**Q: How does the example `ZoomEventHandler` class for the Zoom Video SDK for Web know which listeners to remove later?**

It records each one at registration. The class, shown in the event-handling guide of the Zoom plugin for Claude, creates a `Map` in its constructor with `this.handlers = new Map()`. Its `on(event, handler)` helper calls `client.on` and then stores the handler in that map, keyed by event name. When `destroy()` runs, it calls `client.off(event, handler)` for every stored handler and clears the map afterward:

```javascript
on(event, handler) {
  this.client.on(event, handler);
  this.handlers.set(event, handler);
}

destroy() {
  this.handlers.forEach((handler, event) => {
    this.client.off(event, handler);
  });
  this.handlers.clear();
}
```